**Questions and answers: Matillion's Data Pipeline Language and Claude**

*Who is Matillion?*
It is a large, Europe-based software company with a data integration platform for building and managing pipelines for AI and analytics. Cisco, London Stock Exchange Group and Slack are among the thousands of enterprises that, according to Anthropic's case study, use it for insights, operational analytics and machine learning applications.

*What is DPL?*
DPL stands for Data Pipeline Language, Matillion's proprietary format. It is based on YAML and was designed for people to read.

*Why did Matillion doubt that an LLM could use it?*
DPL has no public training data, and the company at first assumed that LLMs could not understand such a language.

*Did Claude need training on DPL?*
No. Matillion found that Claude understood the language immediately and produced valid pipeline definitions consistently. The case study does not say which Claude version this was.

*What else led Matillion to Claude?*
Matillion cited strong reasoning and tool-calling, meaning the ability to select the right tools and sequence complex operations. It cited stable performance across model versions, which allowed upgrades to newer Claude releases without re-engineering the entire prompt architecture. It also cited consistent behavior: the team never had to "fight" the model.

*How did Matillion describe the decision?*
"The decision to choose Claude was entirely data-driven," said Julian Wiffen, Chief of AI and Data Science. He said that multiple models were tested side by side and that Claude consistently gave the best results for both accuracy and reliability.